**Editing a prompt and serving a user are different kinds of work**

Revising an agent's system prompt changes a definition, as does adding a new environment. Opening a session for a user changes no definition; it runs an existing agent by its stored ID. Claude Managed Agents names these two categories. Create and update work on agents and environments is the control plane, which the recommended setup hands to the `ant` CLI. Running sessions is the data plane, handled by application code, such as Ruby calls to `client.beta.sessions.create`.